A support technician at a continuing-education provider hears the same complaint from an instructor twice in one morning: the Zoom meeting panel appears on the course page, yet she never gets into the class. The Zoom plugin in Anthropic's knowledge-work-plugins repository describes this symptom in the fast decision tree of its Meeting SDK Web Component View preflight runbook:

```
UI loads but cannot join -> wrong role/ZAK/password field or invalid meeting data.
```

The runbook thus directs attention to what is supplied for the join. The technician asks the developers to check that the role is right for the instructor, that the ZAK (the credential needed for host start flows) is correct, and that the password field is right. They also verify that the meeting data is valid; the runbook names `meetingNumber` and password as the meeting identifiers.